An online course on backend development needs a live demo in which Claude writes the JSON body that a server would return for a bad email address. The instructor wants a script short enough for one slide.

Structured outputs on Claude Platform fit, because Claude's response follows a schema sent with the request. The Python SDK steps are to create the client, describe the body as a Pydantic class, pass that class as `output_format` to `client.messages.parse`, and print `parsed_output`. This version uses `claude-opus-5-6`:

```python
from pydantic import BaseModel

client = Anthropic()

class Payload(BaseModel):
    message: str

class APIError(BaseModel):
    code: str
    detail: str

class Metadata(BaseModel):
    request_id: str

class APIResponse(BaseModel):
    status: str
    data: Payload
    errors: list[APIError] | None = None
    metadata: Metadata

response = client.messages.parse(
    model="claude-opus-5-6",
    max_tokens=1024,
    output_format=APIResponse,
    messages=[
        {
            "role": "user",
            "content": "Write an API response: request req_2abc3def has an invalid email.",
        }
    ],
)

print(response.parsed_output)
```